**Reply to a Colleague Who Has Just Enabled the Compliance API**

Hi Tomás,

You asked what you can read now that the Compliance API is on, and which key to use.

The Activity Feed is the part of the Compliance API that returns recorded activities as `Activity` objects. Reading it takes the scope `read:compliance_activities`. A Compliance Access Key with that scope works, and so does an Admin API key with that scope, so check the scope on whichever key you hold.

Don't expect last quarter's events to be there. Recording started when the API was first enabled for your organization, and earlier activity is never filled in afterward. One category behaves differently: an organization enrolled in Access Transparency has its Access Transparency events recorded even while the Compliance API is off. If you are enrolled, some of those events may carry dates from before enablement. Recorded activities stay available for 6 years.

If you perform an action as a test and query immediately, an empty result isn't necessarily a fault. An activity becomes queryable within 1 minute of happening, which is the documented indexing lag. Security posture activities can need more than that minute.

Once your test call succeeds, three design questions remain, and the endpoints don't answer them for you:

1. How will you consume the Activity Feed?
2. How will the output be correlated with your security information and event management (SIEM) system?
3. Where will long-term copies of activity and content be kept?

Send me your draft answers to those three and we can go through the tradeoffs together.

Regards,
Hana